A product manager at a small software company leads a team whose tool generates slide decks, and she is looking through a developer event's program for a talk about judging whether generated slides are any good. She remembers only that the title had something to do with taste and with climbing a hill.

The talk she has in mind is "Evals for taste: Hill-climbing a slide-generation agent", a session of Code w/ Claude 2026. Evals, short for evaluations, are tests that measure a system's output, and the title pairs them with an agent that generates slides. The session has its own page on claude.com at https://claude.com/code-with-claude/session/ldn-ext-evals-for-taste-hill-climbing-a-slide-generation-agent, so she can open that address or look for the exact title among the Code w/ Claude 2026 sessions.